**One shared env file for the worker and my ops scripts?**

*To keep deployment simple I want a single env file on the machine that runs my Claude Managed Agents self-hosted worker: environment key, environment ID and `ANTHROPIC_API_KEY`. Any downside?*

Leave `ANTHROPIC_API_KEY` out of that file. In a self-hosted environment (`config.type: "self_hosted"`), the agent's bash commands, file operations and code run on your infrastructure. Setting the API key on the worker host exposes an organization-scoped credential to those tool calls. The worker polls with its environment key, `ANTHROPIC_ENVIRONMENT_KEY`. The scripts that need the API key are control-plane calls such as work-queue `stats` and `stop` (beta header `managed-agents-2026-04-01`), so give them a separate file and run them from a machine outside the worker host.